**`permission_mode="plan"` (Claude Agent SDK, Python)**

`permission_mode="plan"` is the setting that enables plan mode in the Claude Agent SDK. Plan mode has the agent write a detailed execution plan while refraining from file modifications, command execution and other changes.

```python
permission_mode="plan"
```

One caveat was recorded in the Claude Cookbook chief of staff agent notebook of September 12, 2025, configured with `claude-opus-5-5`: in headless use the agent tried to call its `ExitPlanMode()` tool, which is only relevant in interactive mode.